A beekeeping advisor's lead agent may visit `example.com` and `example.org`. Its disease specialist is given `example.org` and `example.net`, and the developer expects the specialist to use both. In testing, only one of the two ever loads.

Claude Managed Agents (beta, header `managed-agents-2026-04-01`) intersects allow lists in a multiagent session. When several `allowed_domains` lists apply to one thread, `web_search` or `web_fetch` reaches a host only if every list covers it. The specialist, an agent in the `predefined_agents` list of `subagents`, is therefore confined to the overlap with the session agent's list.

| Host | Session agent | Specialist | Reachable |
| --- | --- | --- | --- |
| `example.com` | yes | no | no |
| `example.org` | yes | yes | yes |
| `example.net` | no | yes | no |

For the specialist to read `example.net`, the session agent's list has to cover that host as well.